Halfway through a long incident thread in Slack, Claude reports that it can't reach a vendor's status API. Dana, the admin, allows the hostname, and a teammate retries two seconds later without success. Now the team wonders whether to abandon the thread.

In Claude Tag, Claude's Slack presence, the answer depends on what Dana changed. If she added a domain entry (an allowlisted hostname) to a bundle that already applied to the channel, the thread can stay. Agent Proxy, which forwards the sandbox's allowed requests, picks up a new entry within about a minute, in existing threads as well as new ones, so the team waits briefly and retries in the same thread. If she instead added a bundle to the channel after the thread started, that bundle isn't guaranteed to reach the thread. In that case the team starts a fresh thread to use its entries.